**`session.status_*` webhook event types (Claude API beta)**

`session.status_rescheduled`, `session.status_run_started`, `session.status_idled` and `session.status_terminated` are the session status events of the Claude API beta webhooks. Each data object includes `session_id`, the ID of the session that triggered the event. The similar names `session.status_idled` and `session.idled` belong to two separate event types, with the data types `BetaWebhookSessionStatusIdledEventData` and `BetaWebhookSessionIdledEventData`.